A sales manager, Dana, starts a new conversation and asks for a quarterly review deck. It comes back without the company's branding, and without the regional style she had chosen as her personal preference. She also finds no way to select a style for this conversation.

All three symptoms match one setting in Claude Desktop on third-party (3P). The styles are design systems, the brand templates that Claude follows for designs and slides, and an administrator can turn them off by setting `artifactsDesignSystemsEnabled` to `false` (Claude Desktop 19.9903.0 or later). In that state, users can't pick a design system for a conversation. Claude applies neither the organization's default design system nor the user's own default.

One exception explains why Dana's older pitch-deck conversation still looks on-brand: a conversation keeps the design system that it already uses.